# What caching a repository saves on Claude Opus 5.6: the arithmetic

A refactoring agent sends the same 400,000-token repository to Claude Opus 5.6 in 31 requests, and each reply is 2,000 tokens long. Prompt caching bills a cache write when the repeated content is stored and a cheaper cache read when it is reused. The sums assume one write followed by 30 reads, and they ignore the small uncached part of each request.

**Rates per million tokens:** input $4, output $20, 5-minute cache write $5, 1-hour cache write $8, cache read $0.20.

| Line | Calculation | Cost |
| :-- | :-- | :-- |
| Repository, no caching | 31 × 0.4M × $4 | $49.60 |
| One 1-hour write | 0.4M × $8 | $3.20 |
| 30 reads | 12M × $0.20 | $2.40 |
| Output | 0.062M × $20 | $1.24 |

With caching, the repository costs $5.60 instead of $49.60. A 5-minute write would be $2.00 rather than $3.20. For comparison, the Batch API takes 50% off input and output, so the uncached input would drop to $24.80 and the output to $0.62.

**Repeating the sum for another model.** The $0.20 read is 5% of the Claude Opus 5.6 base input price, and that percentage is not universal:

- 2.5% on Claude Fable 5.2, Claude Mythos 5.2, Claude Fable 5.1 and Claude Mythos 5.1
- 5% on Claude Opus 5.6, Claude Opus 5.5, Claude Sonnet 5.6 and Claude Sonnet 5.5
- 10% on other models